**We pointed web fetch at our managed MCP server in Claude Desktop on 3P. Is that setting enough on its own, or are there gaps?**

There are gaps, and one more key covers them. After setting `replacesBuiltinTools` on the `managedMcpServers` entry, which makes Claude's web fetch get pages through that server's tool, also list `WebFetch` in `disabledBuiltinTools`. That second step is for three cases: older versions, Claude Code used outside the app, and groups that are not given this server.

Expect one side effect of the replacement. Anyone who is given the server but has it turned off loses web fetch: it stops for that person.